Skills, environments, vaults and deployments didn't exist on Amazon Bedrock as of Anthropic CLI version 2.15.0 (2026-12-01), while agents and memory stores did. The files used elsewhere could therefore create, update and archive agents and memory stores on Bedrock, provided `--bedrock-region` was in use, but the command stopped when it met one of the four missing kinds. The `ant` command that behaved this way was `ant apply`.